**Helping new users get past the blank chat box**

Ingrid develops a Claude-powered assistant for a recruiting agency. New hires open it, stare at the empty input and close it again. Experienced recruiters have the opposite complaint: they retype the same request for a job description every morning.

Both groups are served by prompts, the Model Context Protocol (MCP) primitive for workflows that users should be able to trigger on demand. A prompt is a predefined workflow that runs when the user chooses. Prompts suit three kinds of content well:

- predefined conversation starters
- common task templates
- specialized workflows optimized for specific use cases

Ingrid adds a few conversation starters for the newcomers, a task template for job descriptions and a specialized workflow for preparing interview questions. She defines each one as a prompt on her MCP server, and recruiters run them whenever they like.